An owner's accountant is the person to consult when a new hire's status is truly uncertain. Two distinctions can trigger that referral: employee versus contractor, and exempt versus non-exempt. If either one is genuinely unclear, Claude's instructed response is to state the uncertainty openly and send the owner to the accountant, without choosing an answer on the owner's behalf. The instruction appears in the gotchas file of the hiring-screener skill, which ships in Anthropic's small-business plugin, under its warning about auto-creating payroll records.